**The `slws_` identifier for workspace-level Claude Tag settings**

An identifier beginning `slws_` tells which workspace stands behind a Claude Tag Slack channel's model or reply mode when the value comes from the workspace settings level. It differs from Slack's own workspace identifiers, which begin with `T`. The Anthropic Terraform provider's `anthropic_beta_claude_tag_slack_channel` data source returns it as the read-only string `slack_workspace_id`, located in `sources.model.slack_workspace` and `sources.reply_mode.slack_workspace`.

```
sources.reply_mode.slack_workspace.slack_workspace_id
sources.model.slack_workspace.slack_workspace_id
```